**Session idle timeout**, the Claude for Government setting for how long a member can be inactive before being signed out, has a default of 720 minutes (12 hours). It had an earlier default of 24 hours. Tenants that were using that earlier default did not move to 12 hours: they kept 24 hours as a saved value of 1,440 minutes. The setting applies to all products and is found on the admin portal's **Config** page.